Ten seconds and thirty seconds are the two response windows to design for when a remote MCP server uses OAuth with Claude. The 30-second window belongs to refresh requests. The 10-second window covers three kinds of endpoint: discovery, registration, and token. Together they make up the endpoint latency requirement of Claude's OAuth client, one of the points where Claude is more specific than the MCP authorization specification.